`thread_unsupported_request` signals that the Claude API refused a `/v1/messages` request because it included `thread`, the message threads feature. The HTTP status is `400`. This block affects some, not all, requests containing `thread` under the two zero data retention arrangements, Legacy ZDR and EFS ZDR (Enterprise Frontier Safeguards, in beta). The workaround is to send the full conversation again with `thread` left out.